**`CMA_LIMITS__MAX_MODEL_REQUEST_BYTES`**

This variable maps to `limits.max_model_request_bytes`, a self-hosted Claude Managed Agents server setting with a default of `67108864` bytes (64 MiB). It defines the largest volume of messages that a single model call may carry. Oversized messages are handled in stages: images and PDFs are dropped, then the messages are summarized. If they still exceed the limit after both steps, the session ends. The only reason to increase the value is a model gateway that accepts larger calls.